**First deploy to GKE and the Claude token exchange comes back as `authentication_error`. What's the likeliest culprit, and is the real reason logged anywhere?**

Start with the `email` claim. On Google Cloud, the most common cause of a failed Workload Identity Federation exchange is an identity token that lacks it. Add `format=full` when you request the token from the metadata server:

```text
GET http://metadata.google.internal/computeMetadata/v1/instance/service-accounts/default/identity?audience=https://api.anthropic.com&format=full
Metadata-Flavor: Google
```

The `401` `authentication_error` response with the message `Authentication failed` is opaque, so it won't tell you what went wrong. The deny reason appears in the Claude Console on the authentication history page, at `platform.claude.com/keys/workload-identity?tab=history`. Look there to confirm the cause.